Rafael supports two hundred staff at an insurance broker and holds a fresh Google client ID and secret. He wants BigQuery offered to everyone in Claude Desktop, which the broker runs on third-party inference, without walking from desk to desk. He can't find where the values go.

They belong in a managed MCP server entry, a server definition that an admin publishes to the organization from the Enterprise Admin Console. Rafael reaches the console at claude.ai → **Organization settings** and follows this path:

1. Open the **Connectors** page under **Desktop 3P**.
2. Under **Managed MCP servers**, click **Add → Blank**.
3. Fill in the entry for the Google server, such as BigQuery at `https://bigquery.googleapis.com/mcp`.
4. Click **Save changes**.

Users' apps then pick up the new entry, and each person connects to it from **Plugins** in Claude Desktop.